On Monday morning, a game studio's senior programmer opens the repository and finds that a coding agent rewrote the inventory system over the weekend. The change touches dozens of files, and she has to explain it to four teammates before anyone builds on top of it.

CodeRabbit, the Claude-powered code review platform listed in the Claude Marketplace, addresses this need to understand agent-generated changes. It provides three kinds of aid: semantic diffs, logic diagrams and visual walkthroughs. According to CodeRabbit's listing, the purpose of all three is to let a team comprehend what AI shipped. The programmer could bring these to her teammates as a way into the rewritten inventory code, alongside the raw list of changed lines.